Token counting on the Claude API is done before a request is made, when the likely input cost matters. The TypeScript SDK method is `client.messages.countTokens`. It resolves to an object, and that object's `input_tokens` field contains the number of input tokens for the model, conversation and system prompt supplied. In the example, `messages` and `system` are the values planned for the real request.

```typescript
const countResponse = await client.messages.countTokens({
  model: "claude-opus-5-6",
  messages: messages,
  system: system,
});
console.log(countResponse.input_tokens);
```